A legal-tech dashboard needs a progress bar while an agent reviews hundreds of contracts, and the developer plans a callback URL to receive status changes. For dynamic workflow runs in Claude Managed Agents (beta), no webhooks exist. A client follows a run through its `workflow_run.*` events, which appear on the stream of the session's primary thread. Listing the session's events returns them too. The client doesn't see the workflow itself or the agent's calls that start and manage runs, so the events are what the dashboard builds on. It reads `phases` from `workflow_run.created`, advances the bar on `workflow_run.phase_started` and `workflow_run.phase_ended`, and matches events by `workflow_run_id`. It marks the job finished on `workflow_run.status_ended`, always the run's last status event, whose `result` has the type `completed`, `error` or `stopped`.